When the quick web setup setting for Claude Code is changed for an organization, the Claude Compliance API keeps a record of the old and new state. The old state is in `previous_value`, the new one is in `current_value`, and either can be true, false or null. To locate the record, list activities with `GET /v1/compliance/activities`, open the `updates` array of the `ClaudeOrganizationSettingsUpdated` activities, and match on the type `claude_code_quick_web_setup_enabled`.